**Our team is in Sydney, and the daily Claude usage totals don't line up with our workdays. One day is missing too. What's going on?**

Time buckets in the Usage and Cost Analytics API (beta) follow UTC, so a daily bucket covers a UTC day rather than your local one. The `time_bucket_width` parameter takes three widths: `1m` for minutes, `1h` for hours, and `1d` for days. Each row's `starting_at` and `ending_at` show the bounds of its bucket.

The missing day has two possible causes. A bucket with no usage or cost produces no row at all. A recent bucket might also have no rows because its data hasn't arrived yet, so a gap near the present doesn't prove that usage was zero.